**Q: We're pausing live artifacts in Claude Desktop on 3P for a while. They'll all be there when we turn them back on, right?**

Not necessarily. Turning off `liveArtifactsEnabled` does not delete any live artifact (an interactive page that Claude saved on a user's computer). The pages simply no longer open, which means they cannot use connectors or ask Claude. Users see only a saved preview, if there is one.

The catch is retention. Viewing that saved preview does not count as use, so the `chatSessionRetentionDays` key can still delete live artifacts that were made in chats. If your configuration sets `chatSessionRetentionDays`, take it into account before a long pause, because looking at previews will not protect chat-made pages from deletion.